With verification access granted in your cloud and the account-use question answered if it appeared, four short actions remain before a cloud account link is complete in Anthropic's Verification Portal. You ask the portal to check the link, watch for its message that the account is linked, respond to any prompts that follow, and close the flow. The button for the first action is **Verify**, and the button for the last is **Done**.